**A colleague told me Inference hooks only ever see prompts and tool calls, never uploads. Right?**

That describes the default, not the whole feature. Inference hooks, which send chosen content from a Claude Enterprise organization to its AI security server for an allow or deny verdict, also include file checks for uploaded files. File checks are in beta.

Know one risk before relying on them. Failed file checks count toward the same circuit breaker as failed prompt and tool call checks, and a trip stops checks of every kind. With **Send file content** on, a server that refuses large bodies with HTTP `413` can trip it through repeated large uploads. Accept the full request size, or lower **Largest file size (MB)**.